`/plugin install` followed by the plugin's name alone opens that plugin's details pane in a Claude Code terminal session instead of installing it immediately. From there you can review the plugin and choose an install scope. Don't pick an entry from the suggestion list, or you skip the review. When more than one marketplace lists the same name, the **Marketplace** row in the pane shows which one you are looking at.

```text
/plugin install commit-commands
```